After a freight-quoting startup connected a customer's own Amazon S3 bucket, the customer noticed a role allowed to write and delete under a folder called `verify/` and asked why it exists. On Claude Platform, that is the verify role from the Terraform setup file for a customer-held bucket with Enterprise Frontier Safeguards (EFS). It serves "Test setup" and later checks.

Its policy, `anthropic-verify`, confines its object writes and deletes to `verify/*` and `safeguards-data/verify/*`. There, the statement `ProbeUnderVerifyPrefix` allows `s3:PutObject`, `s3:GetObject`, `s3:GetObjectVersion`, `s3:DeleteObject` and `s3:DeleteObjectVersion`. A second statement, `ListVerifyVersions`, allows `s3:ListBucketVersions` for the same two prefixes. A third, `ReadBucketConfiguration`, lets the role read the bucket's configuration. The startup can therefore explain that the write and delete rights let the setup check place, read back and remove probe objects in its own prefixes.